**Q: I assumed `page=2` would give me the second page of user profiles in the Claude API. Isn't `page` a page number?**

No, it's a cursor. The beta List User Profiles endpoint, `GET /v1/user_profiles`, uses cursor pagination, in which each response hands you a string that identifies the next page. Leave out the `page` query parameter to get the first page. Then copy the `next_page` value from that response and send it as `page`:

```bash
curl "https://api.anthropic.com/v1/user_profiles?page=page_MjAyNS0wNS0xNFQwMDowMDowMFo=" \
    -H 'anthropic-version: 2026-10-21' \
    -H "Authorization: Bearer $ANTHROPIC_API_KEY"
```

The cursor shown here is a sample; use the one from your own previous response. Repeat the step until `next_page` comes back as `null`.